**A task-only tool returns an error in a cloud session**

When a tool that can run only as an MCP task (a long job handled by the Model Context Protocol server itself) answers with the server's error in a Claude Code cloud session, check how the server was added. Neither a plugin's server nor one listed in `.mcp.json` is given tasks there. What the cloud supports is a claude.ai connector with task support on protocol revision 2026-07-28, so set up the remote server as a connector.